A workplace tools administrator at a nonprofit wants to know which Slack conversations use Claude most, and has been scrolling through channels to tally mentions.

For Claude Tag sessions, which are started in Slack and have `product_surface` set to `claude_tag`, the Compliance API's `GET /v1/compliance/apps/sessions/remote` can include a `slack` object identifying the session's conversation. It is chosen in this order:

1. The thread, channel or direct message the session serves now. If that is a thread with no first message yet, the object is null.
2. Otherwise, the most recent thread it served.
3. Otherwise, the whole channel it was created for.

A whole direct message is no longer named once its session stops serving it, so direct messages can be undercounted. The object is also null for every session while the list is not narrowed to the products that it serves.